# How to add a flag or option to the `ant` CLI without an Important finding

These steps are for contributors to anthropics/anthropic-cli, the repository of the `ant` CLI for the Claude Platform. Each one avoids an issue that the repository's REVIEW.md tells reviewers to report as Important.

1. **Follow `CLAUDE.md`.** Reviewers report any violation of the repository's `CLAUDE.md` and quote the rule.

2. **Case the name correctly.** In a new hand-written public name written in PascalCase or camelCase, an initialism goes in capitals, as in `APIKey` and `UserID`, unless it starts a camelCase name. A product name that is not an initialism keeps its capitals, as in `GitLab`. The rule does not apply to a name that overrides or implements an existing one, or that is the same option on another client.

3. **List it in the pull request description.** Every new public name, parameter or option belongs there, since an unlisted one is reported.

4. **Test both positions of a global flag.** For a new or changed global flag, the tests set it both before and after the subcommand.

5. **Leave elidable constants unset.** When the Go SDK's doc comment says a constant field such as `Type` can be elided, do not set it on the param struct.

6. **Give scripts a route.** A new prompt, full-screen view or browser launch needs either a flag that skips it or an error that names the alternative.

7. **Check the off state.** Switch the pull request's feature off and confirm that behavior is as it was, because a behavior change that still applies in that state is reported.